`SystemMessage` is the Python Agent SDK dataclass for system messages that carry metadata. It has two fields: `subtype`, a string, and `data`, a `dict[str, Any]`. It also serves as the fallback shape, since any message subtype that has no dataclass of its own arrives as a `SystemMessage`.

```python
@dataclass
class SystemMessage:
    subtype: str
    data: dict[str, Any]
```